**Collecting input through card forms in the Zoom Chatbot API**

The partner-built Zoom plugin in the GitHub repository anthropics/knowledge-work-plugins is a Claude plugin for planning, building and debugging Zoom integrations. Among its skills is team-chat, which includes a short example file, `examples/form-submissions.md`, on how a chatbot gathers input from users.

According to that example, the Zoom Chatbot API lets a developer place forms inside cards, and these forms can collect user input. The submissions arrive via webhook, which is a notification delivered to the developer's application when an event occurs. The event in this case is named `chat_message.submit`.

The team-chat skill lays out the handling pattern as a sequence of three steps. First, the bot sends a card that contains form fields. Second, the application receives the `chat_message.submit` webhook. Third, it validates the inputs and responds, either with an updated card or with a confirmation message. Validation and the reply belong to the same final step, with validation named first.

Two pitfalls accompany the pattern, and both concern what the application does with the data once the webhook has delivered it. One is about types: the skill says to "Always validate types (dates, numbers) server-side." The other is about free text, where the instruction is to "Treat submitted text as untrusted input." Both warnings give content to the third step, since they say where type checks should run and how much trust the text of a submission should receive.